**Design note: two kinds of state in an `ant` CLI admin session**

An admin sign-in with the Claude Platform `ant` CLI changes state in two places, and each has its own reach and its own cleanup.

```bash
ant profile list
unset ANTHROPIC_API_KEY
ant auth login --profile admin --admin
export ANTHROPIC_AUTH_TOKEN=$(ant auth print-credentials \
  --profile admin --access-token)
```

**Shell state.** The `unset` and `export` lines touch environment variables in one shell only, and that is why the sequence belongs in a shell set aside for administration. The token in `ANTHROPIC_AUTH_TOKEN` expires quickly and is never renewed in place. A 401 response is the cue to run the `export` line again. If that doesn't clear it, repeat the same login command followed by the export. To undo shell state, close the shell, or unset `ANTHROPIC_AUTH_TOKEN` and restore `ANTHROPIC_API_KEY` if you use one.

**Profile state.** A profile is the named record under which the CLI stores a sign-in. The login, whose `--admin` flag adds `org:admin` to the usual scopes, writes its credentials to `credentials/admin.json`, following the pattern `credentials/<profile>.json`. A first sign-in under that name also produces `configs/admin.json`. The login makes `admin` the active profile, and other shells share that setting.

Undoing profile state depends on what else exists. With another profile on the machine, reactivate whichever one `ant profile list` marked with an asterisk beforehand, for example with `ant profile activate default`. The `admin` credential survives that switch, and `ant auth logout --profile admin` revokes its tokens and deletes it when it's no longer wanted. With no other profile, `ant auth logout --all` revokes the tokens and removes all profiles and credentials.